**Q: I already named my vault "Alice", so I figured the credentials in it just go by that name. Why do I see `displayName` twice in the Java code for Claude Managed Agents?**

They label two different objects. The vault, which is the beta container for MCP server credentials, gets its `displayName` on `VaultCreateParams.builder()`. A credential stored in the vault gets its own `displayName` on `CredentialCreateParams.builder()`, the same builder that takes the credential's `auth`. In Anthropic's Java example the vault is "Alice" and the credential is "Alice's Slack".

```java
var vault = client.beta().vaults().create(VaultCreateParams.builder()
    .displayName("Alice")
    .metadata(metadata)
    .build());

var credential = client.beta().vaults().credentials().create(vault.id(),
    CredentialCreateParams.builder()
        .displayName("Alice's Slack")
        .auth(auth)
        .build());
```

In this snippet `metadata` is a built `VaultCreateParams.Metadata`, and `auth` is a built `BetaManagedAgentsMcpOAuthCreateParams` holding the tokens.